The `cold-start-interview` skill of Anthropic's law-student plugin (claude-for-legal repository) treats a student as being in bar prep mode when the role is "Law student studying for bar" or the student said they are prepping for a bar exam. After writing the profile, it tells Claude to jump straight into questions: "What's the MBE subject you're most worried about? Let's drill that." If the student chose drill-me mode, where Claude asks and withholds the answer, Claude poses a first question on that subject and adds "Don't look it up."